Marcus already pushes `managed-settings.json` to every laptop at his analytics startup. He wants Claude Code to follow two company habits, and he would rather not package and ship a second file for two lines of text.

The `claudeMd` key fits. It holds managed CLAUDE.md content, meaning organization-wide instructions for Claude, directly inside `managed-settings.json`, so no separate file has to be deployed:

```json
{
  "claudeMd": "Always run `make lint` before committing.\nNever push directly to main."
}
```

The value is a string, with `\n` separating the two instructions here. Claude Code honors the key only in managed and policy settings. If Marcus tries it out in his user, project or local settings first, he will see no effect.